**Review comments on a team's Claude Code onboarding draft**

> "Agent teams are on for everyone, so just start one."

This needs correcting. An agent team is a set of coordinated Claude Code sessions managed by a lead, and the feature is experimental and disabled by default. The draft should also describe the reader's part in orchestrating a team: set up a lead and teammates, assign tasks, and review the work they return.

> "Dynamic workflows have to be written from scratch."

Two options exist. A dynamic workflow is a script that runs many subagents, the workers that do side tasks in their own context. A reader can run a bundled workflow, or have Claude write one that runs many subagents and verifies their findings against each other.

> "`/workflows` shows runs in progress."

True but incomplete. The command lists completed runs as well as running ones, and it reports each run's phase and how many of its agents have finished.

> "`/tasks` is a read-only list of what is still running."

Two changes, please. `/tasks` covers anything in the background of the current session, and from it you can check on an item, attach to it, or stop it. It also keeps showing subagents after they finish.

> "Custom subagents can only be changed by editing files."

Editing files is one route, and the directories are `.claude/agents/` and `~/.claude/agents/`. The other route is to ask Claude, which works for both creating a custom subagent and editing one.

One addition for the end of the draft: mention that running several sessions or subagents at once multiplies token usage.